**Resume check in the clinical-trial-protocol skill**

The clinical-trial-protocol skill, in Anthropic's anthropics/healthcare GitHub repository, generates clinical trial protocols for medical devices or drugs. In Full Protocol mode its first action is to look for one waypoint, meaning a saved progress file:

```
waypoints/intervention_metadata.json
```

If that file exists, the skill loads the metadata, checks the `completed_steps` array and resumes from the next incomplete step. If no metadata exists, the workflow starts from Step 0, which collects the device or drug information.